A provisioning script that assigns External Storage to a new Claude Console workspace, or sets the workspace's human review, has to run on the right credential. An access token works; if the script accepts only API keys, a personal key or service account key scoped to the organization is the alternative, with **Allow API keys to perform sensitive actions** on. The credential that can't do it under any state of that setting is a Console Admin API key, which belongs to no user or service account.